`gzip -9 -n` is the compression command used to update `viewer.html.gz`, the prebuilt Console session viewer vendored in `internal/sessions/web/viewer/` of the anthropics/anthropic-cli repository. A newer build of the viewer is gzipped over the existing file:

```sh
gzip -9 -n -c path/to/viewer.html > viewer.html.gz
```

In this command, `path/to/viewer.html` stands for the newer build. Running gzip as `gzip -9 -n` keeps the output reproducible.